**Q: We're on Claude Enterprise, and `/v1/organizations/connectors` gives me a 404. I'm sending my key and the API version. Was the endpoint removed?**

Check for the beta header first. The Connectors API is in beta, and a List Connectors request without `anthropic-beta: ce-connectors-2026-09-16` returns `404`, exactly as if the endpoint did not exist. A complete request sends three headers: the version, the beta flag, and the key as a bearer token.

```bash
curl https://api.anthropic.com/v1/organizations/connectors \
    -H 'anthropic-version: 2026-10-21' \
    -H 'anthropic-beta: ce-connectors-2026-09-16' \
    -H "Authorization: Bearer $ANTHROPIC_API_KEY"
```

The key can be an Admin API key with `read:connectors` or `read:org_audit`, or a Compliance Access Key with `read:compliance_org_data` while the Compliance API is enabled. Enterprise organizations with HIPAA readiness enabled cannot use the Connectors API.